**My server works. How do people actually get it into Claude?**

First time shipping one of these. I have a remote MCP server hosted and running, and I'm unsure what my distribution options are.

**Answer:** People add an MCP (Model Context Protocol) server to Claude as a connector in one of three ways:

1. **As a custom connector.** A user or an organization Owner enters the server's URL, and Anthropic doesn't review it.
2. **From the directory.** You publish it there after Anthropic approves it, and people find it in Claude.
3. **Inside a plugin.** You bundle the server with the skills that teach Claude to use it, and people install both together.

Directory connectors and custom connectors run on the same infrastructure.